**Measuring the size of a prompt**

Beatriz manages a chatbot for a museum's visitor desk. To judge how large her requests are getting, she divides the character count by a number she guessed, and she has no idea how much the tool descriptions add.

The Anthropic Python SDK can count input tokens for her. `client.messages.count_tokens` takes the model and the message list, and optionally `tools=tools` so that tool definitions are included. The number is read from `response.input_tokens`. For Claude Sonnet 5.5:

```python
MODEL_NAME = "claude-sonnet-5-5"

def count_tokens(messages, tools=None):
    if tools:
        response = client.messages.count_tokens(model=MODEL_NAME, messages=messages, tools=tools)
    else:
        response = client.messages.count_tokens(model=MODEL_NAME, messages=messages)
    return response.input_tokens
```

Here `client` is created with `anthropic.Anthropic()`. Calling the helper once with her tools and once without gives Beatriz two figures to compare in place of her estimate.